**Minimum content length for Claude prompt caching**

The minimum content length is the amount of content that a Claude request must have before prompt caching stores it, and the figure depends on the model. For Claude Haiku 4.5, content must be at least 4,096 tokens long to be cached. The count is the sum of all the messages and blocks being cached, not the size of any individual block. A message such as "Hi there!" falls far short, whereas a long prompt can reach the threshold.